A developer running the Claude Cookbook's Python Slack data analyst bot may want more detail than the progress updates and final report that appear in the Slack thread. The full trace of the agent's run can be watched outside Slack, because every mention of the bot creates a Claude Managed Agents session. To see it, go to the Console and open the session listed under Sessions.